**How to get ready for a first Claude API call**

These steps take a developer from no setup to a first request on the Claude Platform.

1. **Get an account and a key.** Calling the Claude API requires a Claude Console account and an API key from platform.claude.com.

2. **Check your credit.** Before the first API call, open the Billing page in the Claude Console and confirm that the account has credit. If it has none, add credit on that same page.

3. **Install the SDK for your language.** An SDK is the library that your code uses to call the API. Anthropic's Python SDK is the package `anthropic`, installed with pip:

```bash
pip install anthropic
```

   The TypeScript SDK has a different package name, `@anthropic-ai/sdk`, and is used with Node and npm:

```bash
npm install @anthropic-ai/sdk
```

4. **Send a request.** Use the SDK's `messages.create` to send the request to Claude. What comes back is a structured response, which your code then reads.

5. **Settle on a model.** The Claude models to choose among for a job are Fable, Opus, Sonnet and Haiku. Once requests are working, gather some examples from your own use case, run a simple evaluation on them, and weigh cost and latency alongside the results. The Claude Academy course Claude Platform 101 teaches this method as the replacement for guessing.

Expertise in Python or TypeScript is not needed to follow Claude Platform 101. The course asks for comfort reading and writing code in at least one language, basic command-line familiarity, and the ability to follow along and run a script.